Claude Teams, Claude Enterprise, and Claude for Excel all appear among the things that legacy zero data retention (Legacy ZDR) does not cover. The product interfaces of Claude Teams and Claude Enterprise are not ZDR-eligible. A single exception applies, Claude Code on Claude Enterprise, whose own ZDR offering is separate from Legacy ZDR, limited to qualified accounts, and enabled separately by Anthropic. Claude for Excel is not currently ZDR-eligible.